To find out how well a set of tool definitions works when a Claude agent actually uses it, a developer can put test tasks in an evaluation file, give each task to an independent agent along with those tools, and check the answers against the expected ones. Anthropic demonstrates this approach in a Python notebook built on the `anthropic` SDK and the `claude-sonnet-4-6` model. The example appeared in the Claude Cookbook on September 10, 2025, under the title "Tool evaluation."